**Quick tools, slow tools, and who must be ready for both**

Nadia's unit-conversion server answers instantly, and she worries that newer Model Context Protocol (MCP) clients will force her to build a job queue. Her teammate Luis, who writes a client, assumes every reply will now be a handle to poll.

The Tasks extension, `io.modelcontextprotocol/tasks`, settles both points. It lets a server answer `tools/call` with a task handle in place of a final result. Under SEP-2663 (created 2026-04-27, Final), a server that returns the standard `CallToolResult` and never elects to create a task remains fully spec-compliant, so Nadia needs no queue.

The obligation falls on Luis. A client that has negotiated the extension MUST handle both result shapes for any augmented request: the standard `CallToolResult` and the task, which is marked `resultType: "task"`. The server makes that choice per request.